A nurse educator needs a one-page explanation of handwashing technique and is unsure how much background to give Claude. She does not know which details are worth typing. Anthropic's article "Best practices for prompt engineering for 2026" lists four occasions for providing context in a prompt: explaining the purpose or audience for the output, clarifying why certain constraints exist, describing how the output will be used, and indicating what problem is being solved.

The reason it gives is that explaining why something matters helps AI models better understand a person's goals and deliver more targeted responses. The educator can walk through the four in order. She says that the readers are first-week volunteers, that the one-page limit exists because the sheet hangs above a sink, that people will read it while standing there, and that the problem is skipped steps.